Giving everyone access, the same way the university does with Microsoft Office, is how Syracuse University approached Claude. The reasoning was that adopting AI was not enough and that people across the university had to be equipped to use it effectively. This account of the aim comes from Jeff Rubin, the Senior Vice President and Chief Digital Officer who led the rollout, speaking in Anthropic's Claude Enterprise Q&A.